Grace tests a classroom attendance app before release. By clicking buttons out of order, repeating actions quickly and launching a second copy, she has produced seven different error numbers for her bug report.

The Zoom plugin's troubleshooting guide (in `anthropics/knowledge-work-plugins`) defines these global codes of the Zoom Windows Meeting SDK. Two concern missing setup: `SDKERR_UNINITIALIZE` (7) means the SDK was not initialized before use, and `SDKERR_UNAUTHENTICATION` (8) means it was not authorized before use. `SDKERR_NO_PERMISSION` (12) means no permission. `SDKERR_OTHER_SDK_INSTANCE_RUNNING` (14) reports that another SDK instance is in progress, and `SDKERR_TOO_FREQUENT_CALL` (18) reports that API calls are too frequent. The remaining two say less about the cause: `SDKERR_UNKNOWN` (13) is an unknown error, and `SDKERR_INTERNAL_ERROR` (15) is an SDK internal error.